**Someone was hostile to me during an MCP project meeting. It wasn't in writing on GitHub, so is there anywhere I can report it?**

Yes. Send your report to mcp-coc@anthropic.com. The Model Context Protocol (MCP) Code of Conduct governs every channel, repository and meeting of the project, so behavior in a call falls under it just as a comment in a repository does. The Community Moderators handle the reports, and they do so under the project's Contributor Ladder. When a case needs it, the Community Moderators escalate it to the Core Maintainers.